# Public and Private Companies Compared: Sources for Task 1 of initiating-coverage

Task 1 (Company Research) of the initiating-coverage skill, in Anthropic's anthropics/financial-services repository, names different primary sources depending on whether a company is public or private.

**Public companies** are researched through four kinds of SEC filing.

| Filing | What Task 1 takes from it |
|---|---|
| Latest 10-K | Business description, risk factors, MD&A (management's discussion and analysis), financials |
| Recent 10-Qs | Quarterly updates |
| DEF 14A (proxy statement) | Executive compensation, board composition |
| 8-Ks | Material events, acquisitions, management changes |

The company's website and investor relations pages add four more items: investor presentations, the last 2-3 quarters of earnings transcripts, press releases and product documentation.

**Private companies** have their own list of sources.

| Source | Stated use |
|---|---|
| Company website and blog | None singled out |
| Press releases and media coverage | None singled out |
| LinkedIn | Management bios |
| Crunchbase or PitchBook | Funding history |

The distinction shows up in Step 1 of the workflow, Initial Data Collection. The step opens on the company website, where the About pages, product pages, customer case studies and key metrics are reviewed. Gathering filings applies only if the company is public: the latest 10-K is downloaded from SEC EDGAR, along with the most recent 10-Q and the latest DEF 14A, and filing dates are noted. Earnings materials follow, meaning the latest earnings transcript, the most recent investor presentation and 12 months of press releases. Step 1 finishes by documenting the founding date and story, headquarters location, employee count, products or services and key customers.